`claude plugin init` scaffolds a new Claude Code plugin, and `new` is an alias for `init`.

```bash
claude plugin init <name> [options]
```

The files go to `~/.claude/skills/<name>/`, and the command has no flag for another location. The `<name>` value becomes both the directory name and the plugin's `name` in its manifest. In your next session the plugin loads as `<name>@skills-dir`, unless your administrator has blocked skills-directory plugins.